# Decision guide: 64,000 or 128,000 for an agent's `max_tokens`

On the Claude API, `max_tokens` caps one response. For agentic work there are two recommended values, and responses of either size should be streamed.

| Situation | Value |
| --- | --- |
| Ordinary agentic work | 64,000 |
| One cut-off attempt is costly | 128,000, the maximum |

**Why not size the cap to a typical turn?** One over-length turn ends the whole attempt, so the rare long turn matters more than the usual short one. On Anthropic's internal repository tasks, almost every turn finished far below 16,384 tokens. Given more room, only 1.7% of Claude Fable 5.2's turns went past that length, yet capping at 16,384 ended 85% of its attempts.

**What does 128,000 add?** In the same benchmark (one attempt per task, default effort on the Messages API, list prices), it cut off no attempts for either model tested. Claude Fable 5.2 had lost 2% of attempts to the 64,000 cap; at 128,000 it solved 78.2% of tasks at $24.52 USD per solved task.

**Does the higher cap hurt quality?** The data does not show that. Claude Opus 5.5 solved 68.9% at $5.94 USD per solved task with 128,000, against 75.6% with 64,000, but it was never cut off at either value, so the cap cannot account for the difference. Each of these results is one run.

**Does the higher cap cost more by itself?** No. The charge is for tokens generated, and unused headroom is not billed.